**Q: What kinds of warnings can cash-flow-snapshot raise?**

Four kinds are named in the cash-flow-snapshot skill of Anthropic's small-business plugin. A late-payer risk means a customer's habitual lateness moves an invoice out of a forecast window, as in "Customer X historically pays 18 days late; that shifts their USD 8,400 invoice out of the 30-day window into day 48." A payroll crunch warns that cash may not cover payday. A thin data warning appears when a customer has too few payments on record, so the confidence band (the range around the estimate) falls back to the default ±30%. A no-connector warning says the forecast runs on CSV data only, with no real-time accounts payable or recurring cost data, so the bands are wider than normal.